**Getting an access token for a command-line sessions request**

Calling the sessions API of Claude Managed Agents (beta) with cURL requires a credential, and an access token is one option. The token comes from an exchange: the workload presents its identity token and receives an access token. Before that exchange, a setup step is done with the default scope, `workspace:developer`. If the token goes into `ANTHROPIC_AUTH_TOKEN`, confine the variable to the cURL shell, because it outranks federation settings. The mechanism behind both steps is Workload Identity Federation.